An API key saved for a Claude Science plugin's site has a limited reach in Claude. Claude uses it for code that runs in the cloud, and only in your own chats that aren't shared. Two places don't receive the key: code running on your own compute that you connected to Claude, and code in the new version of projects, which is in beta.